Nobody at a food-truck booking marketplace is sure whether the weekly menu-trends agent is worth keeping. Marketing says to switch it off "for now", and the developer is about to file it away for good.

In Claude Managed Agents (beta), that choice matters for a scheduled deployment, an agent run on a recurring cron schedule. ArchiveDeployment is terminal: the schedule stops and the deployment becomes immutable. Since marketing may want the schedule back, PauseDeployment is the right call. It suppresses scheduled triggers, is reversible, and still allows manual runs.

```
POST /v1/deployments/{deployment_id}/pause      (reversible)
POST /v1/deployments/{deployment_id}/archive    (terminal)
```

A paused deployment returns through `POST /v1/deployments/{deployment_id}/unpause`, which resumes from the next occurrence without backfill. Archiving fits only once the team has dropped the report permanently. These requests carry the `anthropic-beta: managed-agents-2026-04-01` header.